Two teams at a logistics company manage developer tools. The platform team lists servers in Claude Code's managed settings, and the desktop team lists servers in the Claude Desktop configuration. After the platform team's Yusuf updates the address of one server, users still get the old address.

Both teams use `sshConfigs`, the key that pre-configures named SSH connections. The Claude Desktop environment picker shows connections from both places: those in Claude Code's managed settings and those in the Claude Desktop configuration. Where two connections have the same `id`, the picker shows the Claude Desktop one.

If both teams defined an entry with `"id": "build01"`, the desktop team's entry is the one users see, and Yusuf's edit stays hidden. The teams can update or remove the Claude Desktop entry, or give the two connections different `id` values so that both appear.